**If one of my batched Claude requests has a typo in a parameter, when do I hear about it? Immediately, I assume, like a normal call?**

Not immediately. The Message Batches API validates the `params` object of each request asynchronously, and validation errors come back only when processing of the entire batch has ended. Most batches finish within 1 hour, but processing can run as long as 24 hours, so a malformed `params` object may go unnoticed for quite some time.

The way to catch it early is to send the same request shape to the regular Messages API first and confirm that you are building the input correctly. Once that test call works, put the same parameters inside `params` and submit the batch.